Before assigning seats in Claude for Government, an organization owner may want to see which seat tiers the organization has to choose from, since the tier governs a member's models and usage. Creating additional tiers of the organization's own is possible if the tenant allows it. The list of seat tiers available to the organization is on the Tiers page.